`--force` and `--prune` are two `ant apply` flags for different mismatches between your files and the Claude API. With `--force`, the CLI applies even where a resource was changed, archived, or deleted outside the files. With `--prune`, it removes resources that appear in the lockfile, `claude-lock.json`, but that no file declares any longer.

```bash
ant apply --force
ant apply --prune
```